Turning on mid-turn consultation in Claude Managed Agents calls for two values: one that enables the feature and one that names a model. The first is written `type: "enabled"` and the second goes in a field called `model`. Both belong to an object named `advisor`, whose place is within the `multiagent` configuration. Written compactly, the object reads `advisor: {type: "enabled", model}`.